While testing a deployment pipeline, Farah presents the same signed token from her identity provider twice, and both exchanges succeed. She would like each token to work only once.

The setting she needs is `check_jti`, a boolean on the federation issuer, which is her Anthropic organization's record of a trusted external OIDC provider. It controls whether the jwt-bearer exchange enforces JTI single-use (replay protection) for that issuer's tokens. She turns it on with the Claude API's beta Update Federation Issuer endpoint:

```bash
curl https://api.anthropic.com/v1/organizations/federation_issuers/$FEDERATION_ISSUER_ID \
    -H 'Content-Type: application/json' \
    -H 'anthropic-version: 2026-10-21' \
    -H "Authorization: Bearer $ACCESS_TOKEN" \
    -d '{"check_jti": true}'
```

Here `$ACCESS_TOKEN` is an OAuth access token with the `org:admin` scope; an Admin API key would not be accepted. The check applies only to assertions that carry a `jti` claim. Tokens without one are accepted with no single-use enforcement, so Farah also confirms that her provider includes `jti`.